An HTTP 400 response to `DELETE /v1/organizations/rbac_groups/{rbac_group_id}/members/{user_id}` on the Claude API can carry one of two codes specific to this endpoint, so the status alone does not tell them apart. The distinguishing value sits in `error.details.error_code` in the body, and it reads either `rbac_group_grants_owner_access` or `rbac_group_owner_access_unconfirmed`. The call is Remove RBAC Group Member, part of the RBAC Groups API reserved for Claude Enterprise organizations, and general HTTP errors remain possible on it too.